Fifty messages per channel is the limit Claude is told to apply when reading Slack channels for a multi-channel digest, and the stated reason is to keep things manageable. The limit applies to the `slack_read_channel` tool, which retrieves recent messages once `slack_search_channels` has turned a channel name into a channel ID. This lookup-then-read sequence is repeated for each channel under the `channel-digest` command of the partner-built Slack plugin in anthropics/knowledge-work-plugins.